On Tuesday, Jonas changed Claude Code to a cheaper model to tidy up some comments. On Wednesday he opened a new session for a difficult migration and found the cheaper model still selected, though he had meant the change to last only an hour.

Claude Code behaved as designed. In the terminal, running `/model` switches models and also saves the choice as the default, which is why Tuesday's selection carried over.

For a temporary change there is a separate key. Jonas runs `/model` and presses `s` in the picker, and the switch applies to the current session only. He can therefore move to Sonnet, which costs less than Opus, for a light and well-scoped task without replacing his saved default. To restore his usual setup now, he runs `/model` and selects Opus normally.